**`MCP_INSPECTOR_PERSIST_TOKENS`**

`MCP_INSPECTOR_PERSIST_TOKENS` controls which acquired OAuth tokens the MCP Inspector persists, and every client (web, CLI, TUI and `mcpdo`) reads it. The value `all` is the default. The value `access` persists no refresh tokens, and `none` means re-authorizing on every run. Client secrets are always persisted, whichever value is chosen.

```bash
MCP_INSPECTOR_PERSIST_TOKENS=access mcp-inspector --web
```